The Design and Slides beta, announced by Anthropic on November 19, 2026, lets a user of Claude Desktop request a design, such as a wireframe, or a slide deck. It applies when Claude Desktop runs through a provider that the organization configures. Examples of such providers are Amazon Bedrock, Google Cloud, Microsoft Foundry, and a compatible gateway that the organization operates itself. Whatever Claude produces can be edited directly in the artifact.